**Claude Tag analytics blank on the 1st?**

*It's the first of the month, our team has been using Claude in Slack all morning, and the analytics page shows nothing. I thought it was live.*

It isn't a live view. The Claude Tag analytics page at `claude.ai/analytics/claude-tag` refreshes once a day, which means whatever Claude does today appears tomorrow. A new month stays empty until its first complete day has passed, so a blank page on the first is expected.

The same lag applies mid-month. If you change a channel setting this afternoon and want to see how spend shifts among the Engaged, Proactive, Scheduled and Monitoring categories, the activity that follows the change won't be visible until the next day.